**`listen.public_url` in Claude apps gateway**

`listen.public_url` in `gateway.yaml` holds the external `https://` origin of Claude apps gateway. It is required whenever the gateway binds to a non-loopback address. The gateway constructs two things from this value alone: the `redirect_uri` for the identity provider (IdP) and its discovery document. `X-Forwarded-*` headers are never used for either.

```yaml
listen:
  host: 0.0.0.0
  port: 8080
  public_url: https://claude-gateway.internal.example.com
```